**Troubleshooting: Test setup fails for an EFS customer-held Amazon S3 bucket**

**Symptom.** A customer deployed the Amazon S3 setup for a customer-held bucket under Enterprise Frontier Safeguards (EFS) on Claude Platform, and **Test setup** fails.

**Cause to check.** Ask where the customer got the file. The setup comes as a seven-role CloudFormation template or a Terraform file, and Anthropic publishes copies of both in its documentation. Those copies exist for review: they let a reader see each role's full policy. They are not deployable, because they contain `o-xxxxxxxxxx` where Anthropic's AWS organization ID belongs. Any setup built from them fails **Test setup**.

**How to confirm.** Search the file that was deployed for the string `o-xxxxxxxxxx`. Check hand-written roles too, since a trust policy copied out of a review copy is also off limits.

**Why the mistake is easy to make.** The headers of both review copies explain how to deploy, so the files look ready to run. Those instructions should not be followed for the review copies.

**Correct file.** Open the **Connect storage** dialog box in the Claude Console and go to its **Create in AWS** step. The file from that step is the only one that the customer runs. The commands in that step already carry your organization ID and the customer's user profile ID, the profile that identifies the customer on your platform, so neither value has to be filled in by hand.